**Q: Which Claude API endpoint do I upload my training data to? I assumed I need to fine-tune Claude before it can act as an assistant.**

There isn't one to point you to, because the Claude API does not currently offer fine-tuning, which is the further training of a pretrained model on additional data. If you want to explore that option, ask your Anthropic contact.

Your assumption also needs a correction. Claude is not a bare language model that you have to shape into an assistant yourself. It has already been fine-tuned to be a helpful assistant, so that step is done before you send your first request through the API.